An independent seller of enamel pins has a new set going on sale and a discount for the first buyers. The text he pasted from his shop newsletter looks out of place on Tumblr, and he wants readers to see plainly that the post is selling something.

Tumblr Posts Skills - Automations.app, a plugin in the Claude marketplace, has an Agent Skill for this kind of writing: tumblr-campaign-announcement. The listing states that it writes Tumblr-native launch posts, product announcements, creator drops and clearly disclosed commercial offers. His pin release falls under product announcements or creator drops, and the discount is a commercial offer, which the skill is described as writing with clear disclosure. "Tumblr-native" addresses his other complaint, since it means written for Tumblr rather than carried over from another channel.

The plugin holds 14 skills in total and is added with the "Add to Claude" link on its claude.com page.